**A fact-checker that must not drift, a researcher that should**

For a science magazine's drafting tool, an editor agent hands work to two other agents. The team improves the researcher weekly and wants each edit used, while the fact-checker should stay at version 3.

In the Anthropic Terraform provider, every change to a Managed Agents agent publishes a new version. Each entry in `subagents.enabled.predefined_agents` (agents to delegate to) or `workflows.enabled.predefined_agents` (agents that a workflow can use) determines which version runs. On the editor's `anthropic_beta_agent`:

```hcl
multiagent = { multiagent_20261001 = {
  subagents = { enabled = { predefined_agents = [
    { agent = { id = anthropic_beta_agent.researcher.id, version = anthropic_beta_agent.researcher.version } },
    { agent = { id = anthropic_beta_agent.checker.id, version = 3 } },
  ] } }
} }
```

The first entry tracks the researcher, so an apply that changes the researcher also updates the list. The literal `3` keeps the fact-checker pinned.